Which sites can the lens-spec helper actually reach? The developer of a camera-gear comparison tool has set different website rules on the lead agent and on its helper, and wants to work out the result on paper.

For Claude Managed Agents multiagent sessions (beta), the rule for `web_search` and `web_fetch` is set arithmetic across the roster agent, every agent that called it, and the coordinator's current lists. The `allowed_domains` lists are intersected, and the `blocked_domains` lists are unioned.

Allow-list example: the coordinator allows sites A, B and C, and the helper allows B, C and D. The helper reaches only B and C.

Block-list example: the coordinator blocks site X, and the helper blocks site Y. The helper can use neither, because a domain blocked at any level stays blocked.

An empty intersection is the case to avoid, since the tool stays present while every call fails with `url_not_allowed`.